**I have uncommitted edits to `CLAUDE.md`. What's a short Python way to see how many Claude tokens they add compared with the last commit?**

Fetch the committed version from git HEAD, read the working copy from disk, and count both with the Anthropic Python SDK. The Claude API's `count_tokens` endpoint is stateless, so the script makes one call per version and subtracts:

```python
from anthropic import Anthropic
import subprocess

client = Anthropic()
def count(text: str) -> int:
    return client.messages.count_tokens(
        model="claude-opus-5-6",
        messages=[{"role": "user", "content": text}],
    ).input_tokens

before = subprocess.check_output(["git", "show", "HEAD:CLAUDE.md"], text=True)
after = open("CLAUDE.md").read()
print(count(after) - count(before))
```

The printed value is the token change for `claude-opus-5-6`. Swap in the model ID you use for inference if it differs.